Every fallback model has to support async tools when a Claude Messages API request uses them, that is, when it has the wait tool, a running result, or a late result. A single unsupported entry in `fallbacks` is enough for a rejection. Each such entry can be replaced with a supporting model or taken out, and `fallbacks` is left out when nothing remains in it. The 400 error that flags this case reads in part `uses async tools, which that model does not support`.